When Claude asks to open a webpage or press a key on a desktop, some code on your side has to make that happen in the real browser or desktop. Anthropic's Python and TypeScript SDKs pass the request along, but the developer is responsible for providing the component that performs it, either by using a provider's version or by writing a custom one. In the beta browser and computer toolsets, this component is called the driver.